**Saved plugin zip won't unzip, yet the request logged success**

*Weird one. Downloaded a plugin version, no error, but the file is broken. Can I compare byte counts to catch this next time?*

Not from the download response, which does not state the archive's size. With the Claude Enterprise Plugins API, a download from `GET /v1/organizations/plugins/{plugin_id}/versions/{version}/content` can be incomplete and still carry status `200`, so a successful status doesn't show that you received the whole file.

Add a step after every download that opens the `.zip`, and treat the version as fetched only once that check passes. For the broken copy you have now, download it again. That request counts toward the limit on read requests, like any other download.